Over a holiday weekend, a museum's audio-guide team lets an agent reorganize its content scripts with nobody at a keyboard. To keep things moving, the developer has written a handler that says yes to every confirmation request the agent raises.

That handler needs to change. In Claude Managed Agents, the `auto` permission policy (Go SDK 1.72.0 and later) lets a tool call pause until the application approves or refuses it. The application sends its answer from the event loop that streams the session's events. For a run that no person is watching, the answer to a paused call is `deny`.

Replying `allow` to every paused call is never the right pattern, on a holiday or on a working day. The museum's weekend handler should return `deny` each time a call pauses, since no one is there to review the request.